# Code review: renaming a managed MCP server

**Change under review.** The `managedMcpServers` key, a JSON array of entries that deploys MCP servers to Claude Desktop on 3P, currently holds this entry:

```json
[
  {
    "name": "internal-search",
    "transport": "http",
    "url": "https://mcp.example.corp",
    "oauth": true,
    "toolPolicy": { "search": "allow", "delete_document": "blocked" }
  }
]
```

The author wants users to see a friendlier title and proposes replacing `"name": "internal-search"` with `"name": "company-search"`.

**Comment 1: use `displayName`.** For users of Claude Desktop 20.24353.0 or later, the way to rename a server is to add `displayName` (shown as **Display name**) and keep `name` unchanged. Users then hold on to their sign-ins and to the choices they made for the server's tools.

```json
[
  {
    "name": "internal-search",
    "displayName": "Company search",
    "transport": "http",
    "url": "https://mcp.example.corp",
    "oauth": true,
    "toolPolicy": { "search": "allow", "delete_document": "blocked" }
  }
]
```

**Comment 2: `name` still matters.** Any rule that names this server keeps referring to `internal-search`. Anyone on a version earlier than 20.24353.0 will also go on seeing `internal-search`.

**Comment 3: if `name` really must change.** Hold the change until every user has opened Claude Desktop 20.24353.0 or later at least once. Should the `url` be moving as well, split the work into two deployments, and ship the second only after every user has opened Claude Desktop with the first in place. Skipping this order can make tools that a user turned off or blocked for that server available to Claude again.

**Verdict:** Changes requested. Please resubmit with `displayName`.